**Q: I'm fairly new to administering Claude Code. My understanding is that `maxEffortLevel` only sets an upper limit, so my developers could still turn effort down if they wanted. Have I got that right?**

You have. In Claude Code, `maxEffortLevel` is a ceiling on the effort level. Anthropic's changelog entry for the setting says it directly: "Users can still pick a lower level." Setting it doesn't lock everyone to a single effort level. It fixes the top of the range, and the levels beneath it stay open to your developers.

Anthropic presents the cap as a way for admins to keep spend predictable. You can place it at the top level of your settings or per model under `modelSettings`.